Which call was it, whose credential made it, and in which workspace did that credential land? A Claude API response answers all three questions in its headers. The workspace that the credential resolved to is in `anthropic-workspace-id`. The organization that owns the credential is in `anthropic-organization-id`. The call itself is identified by a globally unique value such as `req_018EeWyXxfu5pfWkrYcMdjWG`, which is the one to include in a support message about a specific request, and it arrives in `request-id`.